**Why must I validate a `tab_id` that Claude wrote? I figured only my own values get checked.**

Because the API echoes Claude's value back as text. In the Claude API's browser use tool (`browser_toolset_20260801`), a successful `switch_tab` renders as `Switched to tab {tab_id}` and a successful `close_tab` as `Closed tab {tab_id}`, both filled from the call's `input.tab_id`. So the limits for IDs in your `browser_state` tab report cover that input too: non-empty, at most 4,096 characters, no control characters, no Unicode line or paragraph separators. If Claude passes, say, a 5,000-character ID, answer with error text and `is_error: true`, and send no `browser_state` block.